Suppose an intruder might have reached an Owner's account in a Claude Enterprise organization that runs several MCP tunnels. Two actions follow in a fixed order. Securing the account comes before anything is compared. After that, every active tunnel has its certificates and tokens verified, so an organization with three active tunnels does the verification three times. The procedure used for that second action is named "check each tunnel" in the response to a compromise.